`zra:write:team_manages:admin` is the OAuth scope that the Zoom plugin's granular-scopes reference (Anthropic's knowledge-work-plugins repository) gives for Assign Team Managers in Zoom Revenue Accelerator. It is spelled "manages", not "managers". The related membership scopes are `zra:delete:team_managers:admin` for Unassign Team Managers, `zra:write:team_members:admin` for Assign Team Members, and `zra:delete:team_members:admin` for Unassign Team Members.